Two tickets land on junior developer Sophie Morris's desk about the same Zoom Cobrowse integration. One says the token is invalid. The other says a support agent can't find the customer's PIN. She has no idea where to start on either.

The fast decision tree in the Zoom plugin's Cobrowse runbook (anthropics/knowledge-work-plugins) maps each symptom to a starting point.

For an **invalid token**, it says to check the JWT claim names and the signing secret. Claim names must match the required ones exactly, such as `user_id`.

When an **agent cannot find the PIN**, the tree points to a wrong PIN source or a wrong session order. The PIN should come from the customer SDK event `pincode_updated`, and the customer session should be active before the agent joins.